The Compliance API's Delete file endpoint is the second step in removing files that Claude gave a user in a Claude Enterprise organization. Each `claude_file_` ID collected from Get chat messages while the claude.ai chat existed is passed to it, and the timing is flexible: before the chat is deleted or after. Delete file does not spare a shared file. It deletes the file even when another chat or project uses it, and the deletion is permanent. For a file that is already deleted, the response is 404.